**Managed settings for prompt suggestions in Claude Code**

`promptSuggestionEnabled`, set to `false` in managed settings, turns off Claude Code's prompt suggestions (its proposed next prompts) across an organization. The administrator should also set `CLAUDE_CODE_ENABLE_PROMPT_SUGGESTION` to `false` under the managed `env` key. This second step matters because the environment variable takes precedence over the setting, and fixing it in managed settings means users can't re-enable suggestions with their own variable.

```json
{
  "promptSuggestionEnabled": false,
  "env": {
    "CLAUDE_CODE_ENABLE_PROMPT_SUGGESTION": "false"
  }
}
```